# Decision guide: default UI or custom UI for the Zoom Meeting SDK on Android

An Android developer integrating the Zoom Meeting SDK (software development kit) meets two user interface options, default UI and custom UI. Both fall within the scope of the Meeting SDK Android Guide, a file at `skills/meeting-sdk/android/android.md` in the partner-built Zoom plugin for Claude, published in the anthropics/knowledge-work-plugins repository on GitHub. Alongside the two UI modes, that guide covers authentication, the start and join of meetings, and in-meeting feature modules.

**Has the SDK been initialized and authenticated?** If it has not, the UI question can wait. The guide puts initialization and authentication first.

**Has the app joined a meeting successfully yet?** If not, the guide's advice is to use the default UI. The first successful join belongs there, directly after the SDK is initialized and authenticated.

**Does the app require control over the user experience?** This is the guide's single condition for switching. In its words: "Move to custom UI only for required UX control." An app with no such requirement has no reason under this advice to leave the default UI.

Documentation on both options went into the guide's validation snapshot, its record of the material behind it. The crawled documentation paths included `default-ui` and `custom-ui`, together with `get-started`, `integrate`, `start-join-mtg-webinar` and `resource/error-codes`.